# Decision guide: choosing flags when removing a Claude Code plugin

The shell command `claude plugin uninstall <plugin> [options]` (aliases `remove` and `rm`) acts on a single scope per run. Four questions settle how to call it.

**Which scope holds the plugin?** Pass `-s, --scope` with `user`, `project` or `local`. The default is `user`. For a project install, `claude plugin uninstall formatter@my-marketplace --scope project` reports `Successfully uninstalled plugin: formatter (scope: project)`.

**Is this the plugin's last installation?** If the plugin is still installed at another scope or in another project, Claude Code keeps its stored options, its secrets and its data directory, `~/.claude/plugins/data/<id>/`. If it is the only installation left, those three are normally deleted. The `keptData` field in `--json` output won't distinguish the cases: it is `false` when the directory was deleted and also when another installation is the sole reason it survives.

**Should the data directory survive a final uninstall?** Add `--keep-data`. Inside a session, choosing **Yes, uninstall and keep its data** when `/plugin` asks has the same effect on the directory. It also remains without any request when another installed plugin uses the same folder, for instance a plugin whose ID differs only in letter case.

**Should unused dependencies go too?** Add `--prune` to remove auto-installed dependencies that no remaining plugin needs. It asks for confirmation unless you pass `-y, --yes`, and `-y` is required when stdin or stdout isn't a TTY. `--prune` rules out `--json`, so a script chooses between pruning and a JSON result for that run.

```bash
claude plugin uninstall formatter@my-marketplace --scope local --keep-data --prune -y
```